A budget built on $2 / $10 USD per MTok, meaning per million tokens, held up after one Sonnet model's introductory pricing became permanent. The rate first appeared as introductory pricing on June 30, 2026, and on August 10, 2026 Anthropic kept it as the standard price. The model it belongs to is Claude Sonnet 5, the next-generation Sonnet, requested on the Claude API as `claude-sonnet-5`.